Which workspace the beta Anthropic Terraform provider acts in on the Claude API is normally decided by the credential. A provider block can name a workspace too, though it need not, and a mismatch between that name and the credential halts the provider. Apart from non-admin API keys with no workspace scope on provider 0.2.0 and later, switching workspaces therefore can't be done by editing `workspace_id`.